A refusal on Claude Platform is a kind of response with its own defined fields. The reference topic named Refusal responses lists those fields and states when a refusal arrives. It also describes how a refusal shows up in four specific settings: batches, threads, compaction, and Managed Agents. Code that handles refused Claude API requests can be checked against that topic for each setting.